**Code review: adding web search to a Messages API integration**

The pull request adds this entry to the `tools` list:

```json
{
  "type": "web_search_20260209",
  "name": "web_search",
  "allowed_domains": ["https://csagroup.org", "https://canada.ca"]
}
```

The author's notes describe three follow-up tasks: write a handler that performs each search and returns a `tool_result`, treat any response as final, and find some way to list the pages that the searches returned.

**Comment 1: domain format.** Items in `allowed_domains`, the field that limits search results to named sites, are written as bare domains. Remove `https://`. Subdomains of each listed domain are included, so they need no entries of their own.

```json
"allowed_domains": ["csagroup.org", "canada.ca"]
```

**Comment 2: drop the handler.** Web search is a server tool. Anthropic's infrastructure runs the searches, so there is no handler to write and no `tool_result` to send back. Please remove that task.

**Comment 3: a response isn't always final.** The API can pause a long-running turn, and it signals this with a `stop_reason` of `pause_turn`. In that case, send the response's content back as an assistant message, keep the tools the same, and Claude continues. Please add that branch.

**Comment 4: the page list is already in the response.** Each search adds a `web_search_tool_result` block, which holds the results that search returned. Every result carries a `title` and a `url`, so collecting those two fields across all such blocks produces the list you want.